A trial went well: an insurance-brokerage developer pointed his OpenAI SDK code at Claude and liked the policy summaries. Agents now ask for more. They want to upload policy PDFs, see which passage supports each answer, and reuse the same long policy text across many questions.

That list points to the native Claude API, which offers the full feature set, including PDF processing, citations, thinking and prompt caching. His trial ran on the OpenAI SDK compatibility layer, the route that lets an official OpenAI SDK talk to Claude.

His test scripts can stay on that layer, since Anthropic intends it to remain fully functional and free of breaking changes. Anthropic's priority, however, is the reliability and effectiveness of the native Claude API, which makes it the better base for the version that agents will use.